**Can a different model, without tools, write the compaction summary?**

*To keep the summary call lean, I planned to send it to another model and drop my system prompt and tool definitions. This is on-demand compaction on the Claude API.*

Don't slim it down that way. With on-demand compaction (beta `compact-2026-09-04`), the compaction request runs on the conversation's own model, under the conversation's `system`, `tools` and `thinking` settings, and its `messages` are exactly those of a request you already sent. To that you add the beta header, a `max_tokens` large enough for a summary (16,000 or more), and this field:

```json
"compaction": {"type": "summarize"}
```

A few fields must come out because the API rejects them here: `output_config.format`, `stop_sequences`, a `tool_choice` of type `any` or `tool`, and `output_config.task_budget.remaining`.